The "[Retiring] Intuit QuickBooks" connector for Claude, which will stop working in January 2027, lists these analysis and benchmarking tools among others:

- `profit-loss-generator`
- `cash-flow-generator`
- `benchmarking-against-industry`
- `profit-loss-quickbooks-account`
- `cash-flow-quickbooks-account`
- `benchmarking-quickbooks-account`
- `industry-recommendation`

All seven names are lowercase words joined by hyphens, and three of them end in `-quickbooks-account`.